Claude Managed Agents curl calls use the base URL `https://api.anthropic.com/v1` and carry four headers: the API key, the API version, the beta flag for Managed Agents, and the content type. The launch-your-agent skill's reference sets them up once per terminal in a bash array:

```bash
BASE=https://api.anthropic.com/v1
H=(-H "x-api-key: $ANTHROPIC_API_KEY" -H "anthropic-version: 2023-06-01" \
   -H "anthropic-beta: managed-agents-2026-04-01" -H "content-type: application/json")
```

The key that fills `ANTHROPIC_API_KEY` is created at platform.claude.com, under API keys.